A publish based on an older version of an artifact never gets sent in Claude Code 2.1.274; it is halted first, with the newer page provided for merging. In the same release, local sessions stopped beginning a turn whenever a new version of an artifact is published somewhere else. Claude finds out about such a version afterwards, through a later result from the Artifact tool.